# Admin note: reading the Project coordinator toggle

The **Project coordinator** toggle at **Organization settings > Projects** (claude.ai/admin-settings/projects) is the last of three settings that an Owner turns on to enable Projects, the public beta feature in which Claude coordinates threads of work, for a Team or Enterprise organization. Two pieces of text connected with the toggle point to problems.

**A retention message means that the organization is ineligible.** If "Projects isn't available for organizations with a custom data retention period" appears as you turn the toggle on, your custom data retention setting is one of those that Projects don't support. Only some custom retention settings are excluded. Retention is also just one reason for exclusion: organizations that have HIPAA enabled, Zero Data Retention, or customer-managed encryption keys (CMEK) can't use Projects either.

**A role caption means that access is incomplete.** In an Enterprise organization with custom roles, a member's role must grant six permissions for Projects. When any custom role is short of one, the caption **On for some roles** appears next to the toggle. The **Edit role access** control, also beside the toggle, is where you add the missing permissions.

**One role option needs an extra step.** A role can use the **All generally available** option. Because Projects are in beta, such a role needs its **Projects** permission turned on separately. Roles are edited at **Organization settings > Roles** (claude.ai/admin-settings/roles), where **Projects** is in the Chat section of the role.